**The `arguments` field in a `batch_tool` invocation**

`arguments` holds the input for one of the tools that Claude invokes through `batch_tool`, the batch tool shown in the Claude Academy course "Claude with Amazon Bedrock". Its schema type is a string, not an object: the arguments are encoded as JSON text.

```json
"arguments": {
  "type": "string",
  "description": "The arguments to the tool, encoded as a JSON string"
}
```

The Python handler therefore parses the string before passing the result to the target tool.

```python
args = json.loads(invocation["arguments"])
```